The value in `next_page` decides whether a list from the Safety Cases API is finished. Every list response in this beta part of Anthropic's Compliance API holds two fields: `data`, with the results, and `next_page`. While `next_page` is set, send its value as the `page` parameter to get the following page. Stop only when `next_page` returns as `null`. The size of `data` says nothing about the end of the list, because a page can be short, or even empty, while `next_page` still has a value.